**`Your organization's policy isn't fully applied on this computer`**

`Your organization's policy isn't fully applied on this computer` is the message that a Code session can show in Claude Desktop on third-party (3P), where Code is the embedded Claude Code interface. To check for it, an administrator starts a new Code session on a test device that runs Claude Desktop 5.1231.0 or later. If it appears, the next step is to look into the policy status on the device. Its absence isn't proof of success, since Claude Code can still leave out part of the policy.